**"At least one index must be provided"**

This `ValueError` message appears when the hybrid search coordinator in the Building with the Claude API course on Claude Academy is created with no search indexes. One or more indexes, such as a vector index and a BM25 index, pass the check and are stored as a list:

```python
def __init__(self, *indexes: SearchIndex):
    if len(indexes) == 0:
        raise ValueError("At least one index must be provided")
    self._indexes = list(indexes)
```

`SearchIndex` is the protocol shared by all the indexes, and the Python method shown is the constructor of the `Retriever` class.